**Does `closed` on a Safety Case mean Anthropic got our response?**

*I've been treating closed as "all done, we answered."*

Not always. In the Safety Cases API (beta, part of Claude Platform's Compliance API), `status.type` set to `closed` covers several outcomes, and `status.reason.type` separates them:

- `responded`: Anthropic has your response.
- `window_ended`: no valid response reached Anthropic within 7 calendar days of the Safety Case's `created_at`.
- `ended_by_anthropic`: Anthropic ended the Safety Case before that 7-day window ran out.

Of these three, only `responded` confirms what you've been assuming, so branch on the reason instead of the status alone. Anthropic can add close reasons, so your code should also accept a value outside this list.